**`open_telemetry` appears in two places in the Anthropic Ruby SDK**

`open_telemetry` names the OpenTelemetry settings at two levels. As an argument of `Anthropic::Client.new`, it configures the whole client. As a key inside `request_options:` on a method such as `client.messages.create`, it carries settings for that single Claude API call.

```ruby
client = Anthropic::Client.new(open_telemetry: {traces: {content_mode: :content}})

client.messages.create(
  model: "claude-opus-5-6",
  max_tokens: 1024,
  messages: [{role: "user", content: "Hello, Claude"}],
  request_options: {open_telemetry: {conversation_id: "conv_42"}}
)
```

In this example the content mode is set on the client, while the conversation ID is set on one request.